**Continue to Microsoft Entra and Copy link in the Microsoft 365 permission check**

**Continue to Microsoft Entra** and **Copy link** are the two ways to get missing permissions approved after the permission check for Claude's Microsoft 365 connector (Team and Enterprise plans). A Microsoft administrator selects the first and accepts the permissions in Entra. Anyone else selects **Copy link** and sends the copied message to their Microsoft administrator. Both options also save the limits just set on the tools. Approval can take a few minutes to show in Claude, and selecting **Test permissions** again verifies it.